**Reach of an MCP server added from the Claude's connectors tab**

The **Claude's connectors** tab, under **Claude's access** in **Organization settings > Claude Tag**, gives a newly added MCP server the widest reach. The server is turned on in every workspace and channel, with one exception: this doesn't happen when its host is already listed on that tab. An admin who wants narrower reach has two alternatives, which are adding the server to a new bundle or connecting it for one workspace or channel.